Samir looks after the tools budget for a ten-person sales team. A rep wants to use Claude to fill in contact details for a batch of 40 people from Apollo.io, and Samir asks what that will use up and whether it could happen without anyone noticing.

Some operations of the Apollo plugin for Claude Code and Cowork consume Apollo credits. People enrichment costs 1 credit per person, and all three skills use it: `/apollo:enrich-lead`, `/apollo:prospect` and `/apollo:sequence-load`. Bulk enrichment, which `/apollo:prospect` and `/apollo:sequence-load` use, consumes 1 credit per person in the batch, so bulk-enriching 40 people consumes 40 credits. On Samir's second question, the plugin's README states: "The plugin will always warn you before consuming credits".